**`grep "assigned session"`: the check before the kill**

`grep "assigned session"` on the `fetch` container's logs prints the session ID of a `Terminating` sandbox pod on self-hosted Claude Managed Agents. Use your pod's name:

```bash
kubectl -n cma logs cma-sandbox-x7k2p -c fetch \
  | grep "assigned session"
```

For empty output, rerun with `--previous` after `fetch`; a pod that gives no ID even then counts as your session's. Run this check ahead of the kill below, which ends another session's work when aimed at that session's pod:

```bash
kubectl -n cma exec cma-sandbox-x7k2p -c worker -- \
  /bin/sh -c 'kill -KILL -1'
```